# Interview practice: "Our Claude agent slows down as the task gets longer"

**Prompt.** An agent runs its own tool loop against the Claude Messages API. After forty tool calls, requests are large and the first token takes longer to arrive. The interviewer asks whether "threads" would help.

**A strong answer begins by asking which threads.** Claude Platform has two features with the name. Session threads live inside a Managed Agents session and have their own endpoints. Message threads exist on the Messages API alone. Since this agent calls the Messages API directly, message threads (beta) are the relevant feature.

**It then explains the fit.** In a stateless loop, each turn resends the conversation, which is uploaded, validated and tokenized once more. With a message thread the server retains the history for a short time and the agent transmits just the new messages. Requests remain small, and time to first token stays lower and steadier while the conversation grows. Long multi-turn loops are the intended use, whether tool loops or extended chats.

**Follow-up: "So it will be cheaper?"** No such claim should be made. Message threads leave pricing as it is.

**Follow-up: "Will we hit rate limits less often?"** Rate limits are the same with a thread as without one.

**Follow-up: "Can we remove our cache breakpoints, since the server has the history?"** Keep them. A thread performs no prompt caching on the developer's behalf, and choosing breakpoints is still the application's job. A careful candidate adds that some caching limits differ when a thread is in use and should be checked.

**Weak answers** reach for Managed Agents endpoints to manage a Messages API conversation, or describe a message thread as a form of prompt cache.